**We keep some of our Tines 3B spaces synced to git. If Claude builds a workflow through the connector, I assume it opens a pull request and doesn't publish straight to live. Is that right?**

Yes, for git-synced spaces that is how it works: changes publish as a pull request to the connected repo instead of going live. The building steps that the Tines 3B connector supports are creating a workflow, authoring and editing its steps, running code in a sandbox to test those steps, and checkpointing the changes. The last step is publishing live, and the pull request replaces that step when the space is synced to git.